**We want our Claude app cheaper without losing quality. How do I turn that wish into an objective the team can sign off on?**

Write three adoption gates into the plan sign-off, because for a cost-subject-to-quality goal those gates are the objective. A candidate change, whether a prompt edit, an effort cut or a model swap, is adopted only if it passes all three:

1. **Quality band:** its held-out score stays within a named band of the incumbent configuration, with the band stated before running.
2. **Cost margin:** it is strictly cheaper beyond a registered margin, measured at the stated pricing basis.
3. **Mechanism:** the predicted cause shows up in the measurements. An edit meant to remove duplicate lookups must produce fewer tool calls, not just a lower bill.

Register all three before round 1.